Print fragments as they come and start a new line when a message stops: a Go terminal client for Claude can do this by checking types twice. A fragment arrives in a content block delta event and holds either text or partial JSON, so its delta must be inspected too. With the Go SDK's beta streaming tool runner, `event.AsAny()` reveals the event type and the event's `Delta.AsAny()` reveals the delta type.

```go
// inside: for event, err := range events
switch e := event.AsAny().(type) {
case anthropic.BetaRawMessageStopEvent:
	fmt.Println()
case anthropic.BetaRawContentBlockDeltaEvent:
	switch d := e.Delta.AsAny().(type) {
	case anthropic.BetaInputJSONDelta:
		fmt.Print(d.PartialJSON)
	case anthropic.BetaTextDelta:
		fmt.Print(d.Text)
	}
}
```